**Decision Guide: Choosing a Skill in Facebook Ads Optimizer - Automations.app**

This guide matches common advertising questions to four skills in Facebook Ads Optimizer - Automations.app, a Claude marketplace plugin. The descriptions follow the plugin's listing.

**Are results getting worse?** Choose `facebook-ads-account-audit` when the task is to diagnose rising CPA (cost per acquisition), lower ROAS (return on ad spend) or weaker lead quality. Its input is a Meta/Facebook Ads Manager export, which it audits for performance changes, funnel problems and priorities.

**Is the measurement in doubt?** Turn to `facebook-ads-conversion-qa`. It reviews event coverage for Meta Pixel and CAPI, the short name for the Conversions API. Duplicate events, diagnostics, purchase values and measurement discrepancies also fall within its review. One condition applies: the skill uses owner-provided evidence only.

**Does the question concern audiences or where ads appear?** The relevant skill is `facebook-ads-audience-placements`, which analyzes Meta ad-set audiences, Advantage+ controls and placement breakdowns. It is the wrong choice for anyone who wants sensitive targeting proposed or campaigns changed, because it does neither.

**Is new ad text needed?** Pick `facebook-ads-creative-copy`. This skill drafts evidence-based Facebook and Instagram ads, along with primary text, headlines, descriptions and briefs. The listing recommends it for Meta ads, Reels, Stories and creative iterations.

Three of these skills examine something that already exists, whether exports, events or audience and placement data. `facebook-ads-creative-copy` is the one among the four that drafts new material.